For a monthly adoption slide, Marta in HR operations pulled the daily number of people using each skill and added up thirty-one days in a spreadsheet. One skill ended up with more users than the company has employees, because regulars were counted again every day.

The Claude API's Get Skill Usage endpoint (beta organization analytics, Claude Enterprise plan, API key with the `read:analytics` scope) can produce the figure she wants. Its `distinct_user_count` field is the number of distinct users who used a skill on the requested day. In date-range mode, it is recomputed as an exact distinct count over the whole window and is never a sum of per-day values.

```
GET /v1/organizations/analytics/skills?starting_date=2026-03-01&ending_date=2026-04-01
```

The `starting_date` is inclusive and the `ending_date` is exclusive, so this request covers March. A colleague who used the skill on twenty days counts once.